**Decision guide: metadata or content in Anthropic's Compliance API**

Several resources in the Apps section of Anthropic's Compliance API offer one endpoint for metadata and another for content, and the path pattern is not the same for all of them. The right call depends on the resource.

**If the item is a file the assistant created via tool use** (a Claude-generated file):
- For metadata, call `GET /v1/compliance/apps/chats/generated-files/{claude_gen_file_id}`.
- For the binary content, add `/content` to that path.

**If the item is an artifact version:**
- For metadata without the content body, call `GET /v1/compliance/apps/artifacts/{artifact_version_id}`.
- To download the content for compliance purposes, call `GET /v1/compliance/apps/artifacts/{artifact_version_id}/content`. Both paths take the identifier of a version.

**If the item is a project document,** the pattern is reversed:
- The bare path, `GET /v1/compliance/apps/projects/documents/{document_id}`, gets the content and detailed information.
- The suffixed path, `GET /v1/compliance/apps/projects/documents/{document_id}/metadata`, returns metadata without the content body.

**If the item is one version of a Code Artifact,** call `GET /v1/compliance/apps/code/artifacts/{artifact_id}/versions/{version_id}`. This path has no `/content` suffix, yet it delivers content: the version is streamed as the response body, in chunks, with no `Content-Length`. What `multi_file_format=zip` does depends on the version:
- A version with more than one file comes back as a ZIP archive of its files.
- A Claude Doc or a Claude Sheet is the exception to that rule. These are Artifacts whose `artifact_type` is `claude_docs` or `claude_sheets`.